A general counsel suspected that his team's written position on termination rights no longer matched what they signed, since exceptions seemed to be granted every other month. He wanted evidence before rewriting the standard.

The playbook-monitor agent in the Commercial Counsel plugin, from Anthropic's claude-for-legal repository, looks for that pattern. It watches the deviation log, the record of departures from the team's playbook, and proposes a playbook update when a clause has been overridden 5+ times in a rolling 12-month window. It has no fixed weekly slot. It is data-triggered and runs after each deal-debrief, the agent that checks recently signed agreements for deviations.

The agent's updates arrive as pending proposals, and he steps through them with:

```
/commercial-legal:review-proposals
```

A clause overridden only four times in the window would not meet the threshold.